**Statuses in the MCP Inspector's Active Sessions list**

Active Sessions, the MCP Inspector web client's list of connections held by its backend, uses four statuses:

| Status | Meaning |
| - | - |
| This tab | The session the current tab is using; it also shows Attached. |
| Attached | A tab is connected to the session now. |
| Detached | No tab is attached; events queue until a tab reattaches or the backend closes the session. |
| Closed | The transport has died, for example a stdio server process that exited or crashed. |